**Q: Can Claude actually draw our nonprofit's theory of change, or will it only describe it in text?**

Claude can draw it inline, right in the chat. A theory of change is the causal story of why your program should produce its results. Describe the program, and Claude lays that story out as a chain of connected boxes running from inputs through outcomes to impact. The boxes follow the standard logic model categories, so they will look familiar. Every arrow between them is clickable: select one and a short note names the assumption that link depends on. To get the clickable version, ask where the weak links are, because a bare request to draw the theory of change tends to return only the boxes.